# Worked example: tracing tokens through an MCP `verifyAccessToken` function

A verifier is the function that `requireBearerAuth`, in the Model Context Protocol (MCP) TypeScript SDK, calls to judge an access token. This one uses the `jose` library. `oauthMetadata` is the authorization server's metadata, `ISSUER` is its issuer, and `MCP_SERVER_URL` is `http://localhost:3000/mcp`.

```typescript
const jwks = createRemoteJWKSet(new URL(String(oauthMetadata.jwks_uri)));
const JWKS_OUTAGE = ["ERR_JWKS_TIMEOUT", "ERR_JWKS_INVALID", "ERR_JOSE_GENERIC"];

async function verifyAccessToken(token: string): Promise<AuthInfo> {
  try {
    const { payload } = await jwtVerify(token, jwks, {
      algorithms: ["RS256"],
      issuer: ISSUER,
      audience: MCP_SERVER_URL.href,
      requiredClaims: ["exp"],
      clockTolerance: 30,
    });
    return {
      token,
      clientId: String(payload.client_id ?? payload.azp ?? ""),
      scopes: typeof payload.scope === "string" ? payload.scope.split(" ") : [],
      expiresAt: payload.exp,
      resource: MCP_SERVER_URL,
      extra: { sub: payload.sub },
    };
  } catch (error) {
    if (error instanceof errors.JOSEError && !JWKS_OUTAGE.includes(error.code)) {
      throw new OAuthError(OAuthErrorCode.InvalidToken, "Invalid access token");
    }
    console.error("Could not verify the token:", error);
    throw error;
  }
}
```

**Case 1: a valid token with `azp` but no `client_id`.** `jwtVerify` confirms the signature, issuer, audience and lifetime. The returned `AuthInfo` takes `clientId` from `azp`, the fallback claim. A `scope` claim of `"mcp:tools"` is split on spaces into `["mcp:tools"]`, `exp` becomes `expiresAt`, and `sub` goes into `extra`.

**Case 2: a token that fails validation.** The `jose` error is converted to an `OAuthError` with the code `InvalidToken`, and `requireBearerAuth` replies 401.

**Case 3: the key endpoint times out.** `ERR_JWKS_TIMEOUT` is one of three codes that signal the keys could not be fetched, which says nothing bad about the token. The error is rethrown, and any exception other than that `OAuthError` yields a 500.

**Case 4: the authorization server signs with another algorithm.** Replace `RS256` in `algorithms`. The C# example names this setting `RsaSha256`. After such a change in Python, the published keys need an `alg` value.